Keys were rotated yesterday for a game studio's build-triage agents. The administrator pasted the new set into one Keycloak screen and closed the ticket, assuming that the old key was gone.

A Keycloak realm that accepts workload authorization grants from a self-hosted Claude Managed Agents deployment holds the deployment's key set in two places. One is the **JWT Authorization Grant** identity provider, where the set goes in **Validating public key**. The other is the deployment's client, where the **Keys** tab imports it as a **JSON Web Key Set**.

When the deployment has a new key set, replace it at once in both places. Then open that client's **Settings** tab and click **Save**. Without that last click, a removed key can keep working. The studio's administrator still has the second replacement and the save to do.